A channel's Bundle target, returned when a Claude Tag Bundle (a named set of access for Claude) is attached to a Slack channel, has four fields: `type`, `id`, `slack_channel_id` and `created_at`.

```json
{
  "type": "slack_channel",
  "id": "btgt_011CZkZpBv9yQd6wKhAr8MnU1CZkZwPd5fSj8tMxUr3ZcH",
  "slack_channel_id": "slch_011CZkZmRt4vNq8sHbYw2KdX",
  "created_at": "2026-10-19T16:21:44Z"
}
```

Detaching the Bundle later takes this `id` plus the Bundle's own ID. The Claude Tag API is in beta and available to Claude Enterprise organizations only.